The **Seats** page in Claude for Government is read-only. It reports, for each seat tier, how many seats the organization holds and how many are assigned, but an organization owner cannot change anything from it. Two related tasks belong to other pages. Moving a user onto a different seat tier is done on the **Users** page. Creating a self-managed tier, or editing an existing one, is done on the **Tiers** page.